**Picking a tool whose schema comes from Anthropic**

Not every client tool in a Claude API request is one that you design yourself. For bash or text editing, the entry in the top-level `tools` parameter identifies the tool through a `type` value that is versioned by date. Each of these tools has its own list of accepted fields, which should be checked tool by tool. The term for this group, bash and text editor among them, is Anthropic-schema client tools.